**Sending an approved ERP rule to Tres Finance**

Applying a rule over MCP means building an object with `type`, `identifier`, `name`, `accounts`, `filters` and `isIgnore`, where `type` might be "CUSTOM_RULE". Account assignments go under the keys `inventory`, `income`, `expense`, `fee`, `gain`, `loss` and `unrealizedGainLoss`. A key is null, or it holds an object like `{"name": "Digital Assets", "value": "uuid", "type": "asset"}`. The finished object is passed as `$ruleInput`:

```graphql
mutation { upsertRule(rule: $ruleInput) { status } }
```

This is the upsertRule input format documented by tres-erp-rule-suggestions, a skill in the TRES Finance plugin.